**Where does the work actually happen?**

Lucía, a growth manager, types a request in a Slack channel asking `@Claude` to chart last week's signups. A colleague asks for a different report in another thread, and she wonders where each job runs and where the answer will show up.

With Claude Tag, a channel task begins in the Slack workspace, either when a user tags Claude or when a scheduled task starts. Lucía's request gets a session in a thread under her message. The work then runs in a sandbox, an isolated working environment built for that thread, where Claude reads files, writes documents, and runs code.

There is one sandbox per thread, so her colleague's report runs in a separate one. When Claude finishes, the result posts back to Lucía's thread as Claude.